# How to let Claude read a plugin's files in a local Claude Desktop Code session

Claude can report `Path is outside the workspace folders allowed by your administrator` when it tries to read a plugin's files under `~/.claude/plugins/cache` in a local session. Follow these steps when the Claude Code managed settings on the device set `disableSideloadFlags` to `true`.

1. **Update the app.** Move the device to Claude Desktop 7.37095.0 or later. Continue only if Claude still reports the message, in which case the plugin has to be turned on for the device.
2. **Review the plugin.** Once it's on, its hooks run for everyone who receives the settings, even where `allowManagedHooksOnly`, the setting that stops users' own hooks, is `true`.
3. **Find the marketplace's name.** It is the `name` value in the marketplace's `marketplace.json` file.
4. **Turn the plugin on.** Open the managed-settings file, profile, or `HKLM` registry policy that sets `disableSideloadFlags`. Under `enabledPlugins`, add the plugin in the form `plugin-name@marketplace-name` and set it to `true`. Claude Code then installs the plugin and keeps it on for everyone who receives those settings.
5. **Register the marketplace if needed.** When the same settings don't register it yet, add it under `extraKnownMarketplaces`. This procedure doesn't require `allowManagedHooksOnly`.
6. **Restart and test.** After the settings reach the device, ask the user to restart Claude Desktop and start a new session. If that first session still shows the message, have them start another.

Don't work around the message by adding the plugin's folder to `allowedWorkspaceFolders`. That key lists the folders that Claude works in, and the plugin's folder contains hooks and commands that Claude Code runs.